`fromEnv()`, `.apiKey(...)` and `.putHeader(...)` mark the three client setups of the Anthropic Java SDK for the Claude API. Plain `fromEnv()` is the default and is preferred for local development, since no key gets hardcoded. `.apiKey(...)` belongs only where a specific key must be injected. `.putHeader(...)` with `anthropic-workspace-id` serves a key that is not scoped to one workspace.

```java
// Default
AnthropicClient client = AnthropicOkHttpClient.fromEnv();

// A specific key must be injected
AnthropicClient client = AnthropicOkHttpClient.builder()
    .apiKey("your-api-key")
    .build();

// Key not scoped to one workspace
AnthropicClient client = AnthropicOkHttpClient.builder()
    .fromEnv()
    .putHeader("anthropic-workspace-id", "wrkspc_...")
    .build();
```